**Our stored message arrays get huge. Are we allowed to discard the summarized turns on our side and send Claude a shorter list?**

Yes, with two cautions. Under threshold compaction on the Claude Messages API (beta `compact-2026-01-12`, edit `compact_20260112`), the summary arrives in a `compaction` block, and you may drop the compacted messages and send only that block and whatever follows it.

First, inspect the block's `content` before deleting anything. A `null` value means no summary exists and nothing was compacted, so the original messages must stay. Second, trimming is not always safe with async tools, since a tool call can still be running at the `compaction` block. In that setup, the option that is always safe is to keep the original messages and let the API ignore the content ahead of the block.